A contracts manager supporting her first acquisition is told to get the distribution agreements ready for the review software by Friday. She wants to know the sequence and what getting ready involves.

The ai-tool-handoff skill in Anthropic's corporate-legal plugin runs the handoff to Luminance, Kira or a similar tool in four steps: prepare the batch, load it (or instruct the loader), check the quality of the output, and apply a judgment layer. Her question concerns the first step, which has three parts. Claude identifies the batch's documents from the inventory of the VDR, the deal's virtual data room. It specifies the extraction targets, meaning which clause types to pull, as set in `~/.claude/plugins/config/claude-for-legal/corporate-legal/CLAUDE.md`. It also notes the materiality threshold so that the tool's output can be filtered.